Artifacts in chat, in Claude Enterprise, are covered as Eligible Services under versions of Anthropic's Business Associate Agreement (BAA) accepted after December 2, 2025, once the Primary Owner has activated HIPAA compliance and accepted the BAA. The coverage is limited to chat. Published artifact pages are not covered, and neither are artifacts in Cowork (local mode) or Claude Code (local mode), even if they are accessible in the organization. Local mode refers to sessions running on a member's own computer.